**Q: First steps of the job-post-builder DocuSign flow? And what if I'm logged out?**

The job-post-builder skill in Anthropic's Small Business plugin tells Claude to begin by navigating to `https://app.docusign.com`. You should already be logged in. If a login screen appears, Claude is to pause, ask you to log in, and then continue. Next it clicks **Start** and then **Send an Envelope**, which may be labelled **New** or **Use a Template** depending on the UI version. After that, Claude clicks "Upload Documents" and uploads the offer letter, the `[Role]-Offer-Letter.docx` file that the skill created earlier in Phase 5.